A company sells a support chat widget to businesses, and each customer wants Claude hosted somewhere different. The widget's appeal is that replies appear as they are written. Before signing new contracts, the lead developer needs to know whether any model or host would force users to wait for the full reply.

Message streaming through the Messages API is available on every Claude model. It is supported on:

- Claude API
- Amazon Bedrock
- Amazon Bedrock (`bedrock-runtime`)
- Claude Platform on AWS
- Claude Models on Google Cloud (Anthropic managed)
- Claude Models on Google Cloud (Google managed)
- Microsoft Foundry

Its status is stable on all of them. Setting `"stream": true` when creating a Message streams the response as server-sent events (SSE). One host needs separate attention: Amazon Bedrock's `bedrock-runtime` endpoint does not stream plain server-sent events.